Tomasz, a contractor, has been asked to fix the video feature in a language-tutoring iPhone app. He has worked with Zoom meetings before, and he is unsure whether those habits apply to this codebase.

The first check in the Zoom plugin's Video SDK iOS 5-Minute Preflight Runbook, found in Anthropic's knowledge-work-plugins repository, settles this question of integration surface, meaning which Zoom product the app is built on. Tomasz should confirm that the app is a Video SDK custom session flow for iOS and not a Meeting SDK integration. He should then verify that the UI and state are driven by session events rather than meeting semantics.

One more condition applies if the tutoring app runs on a wrapper platform: the runbook says those platforms require JS/native bridge synchronization checks.